**The transcript response already comes with session metadata, so I was planning to throw away what the Compliance API's remote session list gave me. Any harm in that?**

Yes, you would lose three values. On the remote session messages endpoint, the embedded `session` envelope always sets `claude_project_id`, `started_by_user`, and `user.email_address` to `null`, whatever the session's real values are. A `null` project ID there therefore doesn't tell you that the session is outside a project.

Keep the entry from the list endpoint, `GET /v1/compliance/apps/sessions/remote`, and read those three fields from it. `scheduled_task_id` is different: the envelope carries the same value that the list endpoint shows, so either place works. Both endpoints are available only to Claude Enterprise organizations.